**Trying a second direction from the same history**

Suppose you want Claude to explore another approach from some point in a conversation and keep the reasoning so far. With preserved thinking models on the Claude API, Claude Sonnet 5.6 among them, thinking can't be carried over to a different history. When the history will differ, start from a summary. When the history stays intact, add the new direction at the end, either in the first new user message or in a system message following it (where the model accepts those). That is how to fork a conversation.